Setting `jwks_file` in an `auth.issuers` entry makes a self-hosted Claude Managed Agents server read that OpenID Connect issuer's signing keys from a JSON Web Key Set file. The value is the file's path, and it has no default. With it, the server never contacts the issuer. Without it, the server fetches keys from the `issuer_url` host and from the `jwks_uri` host named in the issuer's discovery document, and a network that limits outbound connections has to admit both.

```yaml
jwks_file: /etc/cma/issuer-keys.json
```